Oleg spends part of every coding session as a courier. He copies a ticket out of Linear, pastes a spec from Notion, then grabs a response from his company's in-house inventory API, all so Claude Code has context. He checked the named Claude Code integrations (Chrome, GitHub Actions, GitLab CI/CD, Code Review, and Claude Tag) and found none for these services.

That list is not the limit. For services outside it, Claude Code can be connected through MCP servers and connectors, two means of linking Claude to outside tools. Between them they reach almost anything, with Linear, Notion, Google Drive, and an organization's own internal APIs as examples. Oleg can connect Linear, Notion, and the inventory API this way and let Claude work with those services instead of relying on what he pastes in.